**I'm building a recipe-writing bot on `claude-sonnet-4-6`, and sometimes the reply just stops when my server hiccups. It feels wasteful to regenerate everything. What do I send instead?**

Send a fresh request whose user message contains the text you already received and asks the model to carry on. That is the recovery method for Claude 4.6 and later models. A sample prompt:

```text
Your previous response was interrupted and ended with [previous_response]. Continue from where you left off.
```

Replace `[previous_response]` with the saved content, stream the new request, and append its output to what you had. Only text resumes this way, since tool use and thinking blocks can't be partially recovered. If the interrupted request used structured outputs or strict tools, skip the continuation entirely: throw away the partial output and send the request again.